**Q: `continue: true` throws with my custom Agent SDK store. It has only `append` and `load`. What's missing?**

Your `SessionStore` needs `listSessions`. The method is optional in the Claude Agent SDK's interface, but `query()` and `startup()` call it when `continue: true` is set, and `continue: true` throws if it is undefined. It takes a project key and returns session IDs with their `mtime` values. In TypeScript:

```typescript
listSessions?(
  projectKey: string,
): Promise<Array<{ sessionId: string; mtime: number }>>;
```

The SDK's standalone helper `listSessions({ sessionStore })` calls the store method too. That helper throws when the method is undefined, unless the store implements `listSessionSummaries`. This exemption covers only the listing helper, so `continue: true` still depends on `listSessions`. The Python method is named `list_sessions`.